**Claude Code dynamic workflows and custom roles**

Claude Code dynamic workflows let Claude run large engineering tasks, such as migrations, audits, and codebase-wide bug hunts, from start to finish in a single session. On Claude Enterprise they are on for the whole organization by default. One run can last for hours and use more tokens than a typical session, so decide which roles should have access. For members on custom roles the capability is additive like any other: a role must grant it before they can use it. To restrict a specific group, leave the capability off in that group's role.